**How do I get a list of all the service accounts in my org through the Claude API?**

Send a `GET` request to `/v1/organizations/service_accounts`. This is the Claude API's List Service Accounts endpoint, and it returns the service accounts that belong to the caller's organization, so the credential you authenticate with determines which organization you see. The full URL is `https://api.anthropic.com/v1/organizations/service_accounts`.

Check your credential before you call it: the endpoint needs an OAuth access token carrying the `org:admin` scope, and it will not take an Admin API key. Archived service accounts are left out unless you add `include_archived=true` to the query string.